While cleaning up after a finished project, Fatima runs a Terraform destroy, and one item refuses to go: the record for the bucket that Anthropic has been writing inference data to. She worries that Terraform has now lost track of it.

It hasn't. The item is External Storage, `anthropic_beta_external_storage` in the Anthropic Terraform provider (public beta), and the Anthropic API refuses to delete storage that is in use. A destroy then fails with the API's message, and Terraform keeps the storage in its state. A change that replaces the storage fails the same way while the storage is in use.

Fatima can read the API's message in the failed run. One warning applies if the storage's status is `draining`: there, a refused delete can start a removal that cannot be undone.